**Reading and writing in the Braze connector for Claude**

Tool names in the Braze connector from the Claude marketplace begin with one of two verbs. The `create_` prefix marks the write tools, and the `get_` prefix marks the read tools. The two sets are unequal in size, which agrees with the listing's statement that write support is limited.

Three listed tools write: `create_content_block`, `create_email_template`, and `create_media_library_asset`. They correspond to the three areas that the limited write support covers, namely content blocks, email templates, and media library asset uploads.

Content blocks and email templates can be read as well as created. The write tool `create_content_block` sits alongside `get_content_blocks` and `get_content_block_info`. In the same way, `create_email_template` is accompanied by `get_email_templates` and `get_email_template_info`.

Other subjects appear in the listed tools only under `get_`. Canvases have four such tools: `get_canvas_list`, `get_canvas_details`, `get_canvas_data_series`, and `get_canvas_data_summary`. Events have three, which are `get_events`, `get_events_list`, and `get_events_data_series`. The connector also lists `get_custom_attributes` and `get_dau_data_series`. Integrations are represented by `get_integration_list` and `get_integration_job_sync_status`.

A Braze marketer who asks Claude about a canvas, an event, a custom attribute, or an integration is therefore working with read tools. A request to create a content block or an email template, or to upload an asset to the media library, falls within the connector's stated write support.